Two features share one code path in a Spanish-learning app: instant flashcard checks and detailed critiques of student essays. The developer finds the flashcards slower and pricier than he would like, yet he does not want shallower essay feedback.

The effort parameter fits this split. It controls thinking depth, latency, and cost, and a level should be chosen for each workload, so flashcards and essays can each get their own.

When a request leaves effort unset, the Claude API default depends on the model:

| Default effort | Models |
| --- | --- |
| `high` | Claude Sonnet 5.5, Claude Fable 5.2 |
| `medium` | Claude Sonnet 5.6, Claude Opus 5.6, Claude Haiku 5.5 |

His app runs on Claude Sonnet 5.5, so both features have been running at `high`. Moving to Claude Sonnet 5.6 with effort still unset would put both at `medium`.